# Reading a stream trace: the `estimated_tokens` field

A `thinking_delta` is the streamed event payload that adds to a thinking block in a Claude API response. A beta feature attaches a rough measure of reasoning volume to these events. Sending the `thinking-token-count-2026-05-13` beta header adds an `estimated_tokens` field, which lets an app tell its user how much Claude has thought so far.

The trace below is an illustration of three events from one thinking block on Claude Opus 5.6, with the header sent.

```sse
event: content_block_delta
data: {"type":"content_block_delta","index":0,"delta":{"type":"thinking_delta","thinking":"","estimated_tokens":150}}

event: content_block_delta
data: {"type":"content_block_delta","index":0,"delta":{"type":"thinking_delta","thinking":"","estimated_tokens":null}}

event: content_block_delta
data: {"type":"content_block_delta","index":0,"delta":{"type":"thinking_delta","thinking":"","estimated_tokens":90}}
```

**First event.** The field sits inside `delta`, next to `thinking`. Here `thinking` is an empty string, so the event brings a number and no text. The running total is 150.

**Second event.** A `null` means that this event has no estimate. The total stays at 150.

**Third event.** The 90 does not mean that the count fell. Every value approximates the reasoning tokens since the last estimate, so it is an increment, and the total becomes 240.

Two things cannot be read from such a trace. One is the bill: the values are approximate, and billed tokens come from `usage`. The other is the health of the request. Estimates follow no fixed schedule, so a long gap between the 150 and the 90 would not show that the response had stalled. A counter that stands still for a while and then jumps is consistent with a healthy response.